**My agent's system prompt keeps growing, and I've started stashing notes in metadata too. How much room is there?**

For a Claude Managed Agents agent created with `agents.create()`, the `system` prompt, which defines the agent's behavior, can be up to 100K characters. Metadata is much tighter: `metadata` holds at most 16 key-value pairs, with keys up to 64 characters and values up to 512 characters. A longer note about what the agent is for fits better in `description`, which allows up to 2048 characters. All three fields are optional. In the TypeScript SDK:

```ts
const agent = await client.beta.agents.create({
  name: "Coding Assistant",
  model: "claude-opus-5-6",
  system: "You are a helpful coding agent.",
  description: "Reviews pull requests for the web team.",
  metadata: { team: "web" },
});
```